**Q: Anthropic just told us we're eligible for Enterprise Frontier Safeguards. What happens next, and where?**

An Organization Admin opens the Programs page in the Claude Console (https://platform.claude.com/settings/programs) and accepts the terms there. After that, follow the setup guide for your platform to configure Enterprise Frontier Safeguards (EFS), which is in beta.

For organizations that are a step earlier, the same page is the place to start: if it doesn't show **Enterprise Frontier Safeguards**, apply first and wait for Anthropic to confirm eligibility. Access works differently on Amazon Bedrock, where it comes through AWS, and on Claude Models on Google Cloud (Google managed), where it comes through your Anthropic account team.